**"v for voice" seemed like the obvious push-to-talk key in Claude Code. Any reason not to? Caps Lock was my second idea.**

It depends on the mode. In hold mode, where you keep the key pressed while speaking, avoid binding `voice:pushToTalk` to a bare letter like `v`. Claude Code detects a hold through key-repeat, so the letter gets typed into your prompt during the warmup before recording begins. Stick with `Space`, or choose a modifier combination such as `meta+k`, which begins recording on the first keypress without any warmup. Tap mode (tap to start, tap again to send) has no warmup, so most keys are fine there.

`Caps Lock` won't work in either mode. Some keys are never delivered to terminal applications and can't be bound, and trying to bind `Caps Lock` shows an error.